To tick rows off a spreadsheet, a property management firm's script needs to know which removal succeeded each time it takes Claude's maintenance tools away from a building's Slack channel. The developer wonders which fields to read.

The tools are a Bundle in the Claude Tag API, a beta available only to Claude Enterprise organizations, and each attachment of a Bundle to a channel or workspace is a Bundle target. Deleting a target returns this confirmation:

```json
{
  "type": "bundle_target_deleted",
  "bundle_target_id": "btgt_011CZkZpBv9yQd6wKhAr8MnU1CZkZwPd5fSj8tMxUr3ZcH",
  "id": "btgt_011CZkZpBv9yQd6wKhAr8MnU1CZkZwPd5fSj8tMxUr3ZcH"
}
```

The script can check that `type` equals `bundle_target_deleted` and match the row on `bundle_target_id` or `id`, since both hold the deleted target's `btgt_` ID. The confirmation covers that one attachment. Claude still has the Bundle's access through any other attachment, including one on the channel's workspace.